**What does ga4-landing-view-grain check?**

It audits landing pages and page-path/content reports in Google Analytics 4 (GA4). The skill, one of those included in GA4 Skills by Automations.app on the Claude marketplace, looks for four kinds of problem: mismatched scope, repeated views, mixed hosts, and web/app stream scope. Beyond the audit, ga4-landing-view-grain builds what the listing calls actionable content comparisons. An analyst comparing a landing-page report with a page-path report, or dealing with both web and app streams, would turn to this skill. Automations.app describes the plugin's skills as read-only and independent of Google.